**The terminal bell in Claude Code's screen reader mode**

The terminal bell, meaning the terminal's alert sound, tells a user of Claude Code's screen reader mode (version 2.1.181 or later) that Claude needs attention. It sounds at three moments: when Claude finishes a reply, when a permission prompt appears, and when a long-running tool finishes. Some terminals keep the alert sound off by default, so anyone who hears nothing should check the bell setting in the terminal application.